# Code review: a company MCP server for all Claude Code users

A platform engineer proposed this `managed-mcp.json` for Claude Code:

```json
{
  "mcpServers": {
    "company-internal": {
      "type": "stdio",
      "command": "/usr/local/bin/company-mcp-server",
      "args": ["--config", "/etc/company/mcp-config.json"],
      "env": {
        "COMPANY_API_URL": "https://internal.example.com"
      }
    }
  }
}
```

The description read: "Ship through server-managed settings. Developers keep their own MCP servers."

**Format: approved.** The file has the same shape as a project `.mcp.json`, with a top-level `mcpServers` object. This `stdio` entry has `command`, `args` and `env`, while an `http` entry would carry a `url`. The `env` block holds only a URL, which matters because any user on the machine can read this file and credentials don't belong in it.

**Delivery: change required.** Server-managed settings can't carry `managed-mcp.json`, because it is a standalone file. Claude Code reads it from disk: `/etc/claude-code/managed-mcp.json` on Linux and WSL, `/Library/Application Support/ClaudeCode/managed-mcp.json` on macOS, and `C:\Program Files\ClaudeCode\managed-mcp.json` on Windows.

**Intent: the file does not match the description.** Listing servers in `managed-mcp.json` is the fixed deployment pattern. Every developer would get `company-internal`, but servers they configure in Claude Code would stop loading. The pattern that lets users keep their own servers is provided servers, set up with `managedMcpServers` in managed settings. That setting is also the way to deliver servers through managed settings, without exclusive control.

**Open question for the author.** The provided servers pattern gives users the remote servers that the administrator lists, and `company-internal` is written here as a `stdio` command. Please say whether a remote version exists or whether fixed deployment is acceptable.